# Lab exercise: one counter, three places in Claude Code

This exercise shows a tool-call count at three render sites, the places where a Claude Code mod's `ui.render` hook can draw. All hooks go inside the mod's JavaScript `register(on)` function, with `let calls = 0` at module level.

**Step 1: count.** Each tool call raises the number and requests a redraw.

```javascript
on('tool.call', async ($, e, next) => {
  calls += 1
  $.ui.invalidate('ui.render')
  return next(e)
})
```

**Step 2: draw beside the prompt.** Confirm that Claude Code is v2.1.331 or later and, in the terminal, run `/tui fullscreen` at the Claude Code prompt, since `BesidePrompt` requires fullscreen rendering there. The hook prints `busy` or `idle` plus the count at the bottom right and passes the event on if the text is wider than `e.props.maxColumns`.

```javascript
on('ui.render', { component: 'BesidePrompt' }, async ($, e, next) => {
  const { Text } = $.ui.resolve(e)
  const status = (e.props.isWorking ? 'busy ' : 'idle ') + calls
  if (status.length > e.props.maxColumns) return next(e)
  return Text({ children: [status] })
})
```

**Step 3: take a row in the band.** The band lies directly above the prompt input. On v2.1.323 or later, this tree becomes the mod's own row, stacked with other mods' rows in run order. Returning `next(e)` draws nothing.

```javascript
on('ui.render', { component: 'AbovePrompt' }, async ($, e, next) => {
  if (calls === 0) return next(e)
  const { Text } = $.ui.resolve(e)
  return Text({ children: ['Tool calls: ' + calls] })
})
```

**Step 4: add a line under the spinner.** At `Spinner`, `next(e)` gives a reference to Claude Code's drawing, `{ type: 'engine', ref }`, unless a mod running later returned its own tree. Nesting the reference in a `Box` keeps the animation.

```javascript
on('ui.render', { component: 'Spinner' }, async ($, e, next) => {
  const { Box, Text } = $.ui.resolve(e)
  const theirs = await next(e)
  return Box({ flexDirection: 'column', children: [theirs, Text({ children: ['Tool calls: ' + calls] })] })
})
```